Keeping books up to date means handling transactions as they come in and checking each account against its statement. In Claude, a user can link bank and card accounts, categorize and match incoming transactions, reconcile every account to its statement, and maintain the chart of accounts along with product, customer and vendor records. These tasks are offered by the Intuit QuickBooks Plugin, which works with QuickBooks Online.